Retrieval Augmented Generation (RAG) is the fifth module of the Claude Academy course "Claude with Google Cloud's Vertex AI". Its lessons are Introducing Retrieval Augmented Generation, Text chunking strategies, Text embeddings, The full RAG flow, Implementing the RAG flow, BM25 lexical search, A Multi-index RAG pipeline, Reranking results and Contextual retrieval. The module closes with the Quiz on Retrieval Augmented Generation, which takes 6 minutes and is quiz 5 of the course's 9.